**Required agent fields on a deployment?**

*Terse one. Claude Managed Agents, creating a scheduled deployment. Can I skip the environment and let it pick one?*

No. Both `agent` and `environment_id` are required when you create a scheduled deployment, the Managed Agents beta feature (header `managed-agents-2026-04-01`) that starts a session on a cron schedule. The two fields take the same shapes as in `sessions.create`, so the values you already pass when starting a session by hand carry over. In a raw HTTP body sent from a shell script, that part reads:

```json
"agent": "$AGENT_ID",
"environment_id": "$ENVIRONMENT_ID"
```

In the Python SDK the matching arguments are `agent=agent.id` and `environment_id=environment.id`.